The draft proof in a math-proof siege run gets checked even when the select judge leaves no verification query behind. A fixed instruction asks the worker to go through the argument step by step, testing every inequality, interchange, cited result and 'it follows that', then to list every error or gap in order of severity and say explicitly whether the main claim is proved. The session joins this text to proof.md in the shell, under the heading "## The draft proof", so that the draft is not retyped. The file that `/math-proof:siege` produces this way is r3_verify.md in the run directory.